When code written for the Claude API moves to Claude Platform on AWS and one call is refused, a missing IAM permission is not the only possible cause. The route may not be offered there at all. Availability on this platform is limited to the routes that are paired with an `aws-external-anthropic` IAM action, such as `POST /v1/files` with `CreateFile`. Public routes outside that pairing, known as the route-to-action mapping, are denied by the gateway.